**Q: Smallest possible setup to see Anthropic Python SDK spans in my terminal? Imports too, please.**

Three lines of OpenTelemetry setup are enough: create a tracer provider, attach a processor that wraps the console exporter, and register the provider. `TracerProvider` is imported from `opentelemetry.sdk.trace`. Both `ConsoleSpanExporter` and `SimpleSpanProcessor` are imported from `opentelemetry.sdk.trace.export`.

```python
from opentelemetry import trace
from opentelemetry.sdk.trace import TracerProvider
from opentelemetry.sdk.trace.export import ConsoleSpanExporter, SimpleSpanProcessor

provider = TracerProvider()
provider.add_span_processor(SimpleSpanProcessor(ConsoleSpanExporter()))
trace.set_tracer_provider(provider)
```

Run this before the first Claude API call that you want traced. With it in place, each span (the trace record of an operation) that the Anthropic SDK produces is printed to the console.